Claude Pro costs $20 per month in the US. Where local currency is supported, the plan is priced in that currency, and the monthly price varies by region. Tax handling differs too: in some regions the displayed price already includes applicable taxes, while in others tax is added at checkout.